An orchard-management app models each agent job as either "busy" or "over", and growers lose their spray-schedule conversations whenever the job hits a hiccup or waits for an answer. Two states are too few, because a Claude Managed Agents session reports four through its status events:

| Event | Meaning |
| --- | --- |
| `session.status_running` | The agent is actively working. |
| `session.status_idle` | The agent has stopped and awaits input. |
| `session.status_rescheduled` | The session is (re)scheduling after a retryable error, ready for the orchestration system to pick up. |
| `session.status_terminated` | The session has ended and is irreversibly unusable. |

Only the last row justifies closing the conversation for good. It occurs on completion as well as on error, so it shouldn't be displayed as a failure automatically. A rescheduled session follows a retryable error and has not ended, while an idle one is waiting for input, such as the grower's next message.